`AADSTS50011` is the redirect URI mismatch error that can appear at sign-in when an admin registers their own Entra (Azure AD) app for the Claude Office add-in, following the guide in the claude-for-msft-365-install plugin. It has two causes: one of the two required redirect URIs is missing from the app registration, or a URI was added under the wrong platform. The required URIs are:

```
brk-multihub://pivot.claude.ai
https://pivot.claude.ai/msal-redirect.html
```

Both belong under the Single-page application (SPA) platform, not under Web and not under Mobile/desktop.